A Claude API application does not need one branch for turns with only client tool calls (tools your code runs) and another for turns that also include a server tool call (a tool Anthropic runs). Both are handled by answering the client `tool_use` blocks with `tool_result` blocks and keeping the tool definitions unchanged. Code written as the mixed-turn continuation therefore covers client-only turns as well.